**I just uploaded a plugin, and my script tries to add it to a Claude Tag Bundle straight away. The API says it's not available to the organization. Did the upload fail?**

Not necessarily. An uploaded plugin goes through a content scan, so if the error arrives right after the upload, wait for that scan to finish and retry.

The error you hit is `plugin_not_available`, status `400`, from the Claude Tag API, which is in beta for Claude Enterprise organizations. It means that an ID you added names no plugin that your organization can add:

```text
plugin_ids: names a Plugin that is not available to the organization
```

When timing isn't the cause, take each ID in `error.details.plugin_ids` and check it against the conditions for adding plugins.